**Q: Am I right that the commercial-legal SaaS review won't go ahead if we never set up the playbook for our side of the deal?**

You are. The saas-msa-review skill in Anthropic's claude-for-legal repository works from either a sales-side or a purchasing-side playbook in the team's config. When the side that matches the agreement reads `[Not configured]`, Claude is instructed to stop and tell the user to run this command before the review can proceed:

```
/commercial-legal:cold-start-interview --side <side>
```

The cold-start interview is the plugin's conversational setup, which asks about the team's playbook positions and escalation rules and writes its practice profile. The `<side>` placeholder stands for the side that still needs configuring.